Turn count and context growth set the per-run cost in one measured cost-reduction case for a Claude-powered app, so stripping instructions from the prompt's opener left spending unchanged. The explanation goes beyond the idea that models skip dead text. One removed instruction, a forced-reasoning ritual, was indeed never followed, but another, requiring a plan file, was carried out in 17 of 20 runs. The finding is that even obeyed prompt scaffolding was not where the cost lived.